Non-English-speaking families need a way to take full part in child welfare processes, and interpretation carries a cost. One Claude-powered feature addresses both points, Anthropic's customer case study says: a family fills out forms in the language it prefers, and caseworkers receive the responses translated automatically. The child welfare technology company Binti provides this feature under the name Binti Translate.